**We run Claude Code sessions in a self-hosted environment, and cloning from our GitHub Enterprise Server fails. I assumed allowlisting Anthropic's IP addresses was the fix for every clone problem. Isn't it?**

Not for this case. If a Claude Code session in a self-hosted environment can't clone a repository from GitHub Enterprise Server (GHES), check that the environment's runner is able to reach your GHES instance. Allowing inbound traffic from Anthropic's outbound IP addresses is the check for a different symptom, namely Code Review or Anthropic-hosted cloud sessions timing out. Flows that Anthropic hosts before a session begins, such as the repository picker, have their own network requirements, so treat them as a separate item. Your organization also needs a Team or Enterprise plan, because those are the plans that include GHES support.